**Q: We have two Safety Cases still open in our EFS bucket. Can I kick off the bucket replacement today and answer them later?**

Deal with the cases first. On Claude Models on Google Cloud (Google managed), replacing an Enterprise Frontier Safeguards (EFS, beta) bucket begins with responding to that bucket's open Safety Cases, the reports of possible misuse from automated review, and waiting until they close. You respond by investigating each case and saving a response file in the same bucket at `gs://YOUR_BUCKET/review-responses/CASE_ID.json`, where `CASE_ID` is the case's `id`. The Terraform work for the new bucket follows once they have closed. After the replacement, keep the old bucket working until it expires, because Anthropic needs it for data already stored.